**Retrospective: restarting a Claude sublease summarizer (Python)**

Consider a team that judged Claude a good fit for summarizing sublease agreements and began coding the same day.

**What was skipped.** Between deciding on Claude and building, two steps belong: determining which details the summaries should extract, and establishing success criteria for judging their quality. The team did neither.

**Why it mattered.** Their request said little more than "summarize this agreement." A document has no single correct summary, and without clear direction it can be difficult for Claude to work out what to include. The team also had no agreed standard for deciding whether any output was acceptable.

**What changed.** They wrote the wanted information as a Python list. Each string gives a category and then its sub-items in parentheses:

```python
details_to_extract = [
    "Parties involved (sublessor, sublessee, and original lessor)",
    "Property details (address, description, and permitted use)",
    "Term and rent (start date, end date, monthly rent, and security deposit)",
    "Responsibilities (utilities, maintenance, and repairs)",
    "Consent and notices (landlord's consent, and notice requirements)",
    "Special provisions (furniture, parking, and subletting restrictions)",
]
```

The six entries cover who is bound by the agreement, what property it concerns, how long it runs and what it costs, who handles utilities and upkeep, which consent and notices are required, and extras such as furniture, parking and limits on subletting. These categories are an example suited to subleases.

**Remaining action.** The team still has to agree on success criteria, such as factual correctness and conciseness, before it resumes the build.